A product manager named Tomás asks his engineering lead why anyone would want a coding agent inside a chat app when developers already have their own tools. The lead points to the reasoning Anthropic gave on December 8, 2025, when it announced that tasks could be delegated to Claude Code from Slack, in beta as a research preview. Anthropic wrote: "The critical context around engineering work often lives in Slack, including bug reports, feature requests, and engineering discussion." Tomás recognizes the pattern, since his own feature requests and the debates about them sit in channels. By Anthropic's account, that is why the Claude Code and Slack integration starts from the conversation: a person tags Claude in Slack, and a Claude Code session is spun up using the surrounding context.